What an API customer would actually have saved in one frontier-hard Claude migration was a little less than first reported: roughly 40% against baseline rather than 43%, with the 46% figure against the same model's high effort also a few points generous. The comparison stayed fair, because both arms were priced the same way each time. The gap arose from accounting: the higher figures used the eval harness's own token ledger, while the lower ones use exact token counts from the cache breakpoints.